**Q: My understanding is that a Zoom Video SDK web app gets notified when the host asks a user to unmute, and then it's up to the app to prompt them. Do I have that right?**

You do. The Zoom Video SDK for Web fires `host-ask-unmute-audio` when the host asks the current user to unmute, and the payload includes a `reason` field. In the event-handling example from the Zoom plugin, a partner-built Claude plugin in Anthropic's knowledge-work-plugins repository, the handler logs that reason and then shows the user an unmute prompt:

```javascript
client.on('host-ask-unmute-audio', (payload) => {
  console.log('Host requested unmute:', payload.reason);
  showUnmutePrompt();
});
```

The example leaves `showUnmutePrompt()` undefined, as a placeholder for your own UI code.